"Swap the databases," "Revoke outdated credentials," and "Stop schedules and workflows" are the middle stages of a database restore for self-hosted Claude Managed Agents, performed in that order. They come after the backup has been loaded into a second database and before the old server is started. The swap gives the restored database the current database's name. Revoking deals with secrets that changed after the backup. The third stage halts work that would restart with the server. It applies only when the backup was taken on release 0.20.0 or later, so skip it for backups from earlier releases.